A question asked in Slack must get the same answer as when it is asked in an IDE, a dashboard tool or a standalone agent session. That is the standard Anthropic's data team set for its Claude analytics skill in a June 3, 2026 article. To meet it, the team avoids hardcoded repo paths and surface-specific namespaces, and distributes each merged change automatically in three ways: a plugin marketplace (IDE users), cloud-storage blobs (hosted apps reading a single file) and resources served over MCP. All three draw from a single canonical source, the data repo.